`Handlers` in the Anthropic C# SDK and `addInterceptor` in the Anthropic Java SDK both register middleware, the code that runs before a request is sent and after its response is received. C# sets two at client creation with `Handlers = [first, second]`, and each one forwards with `next(request, cancellationToken)`. Java chains one call per middleware, `.addInterceptor(first).addInterceptor(second)`, and each one forwards with `nextClient.execute(request, requestOptions)`.